# Decision guide: the Claude Office add-in is missing

Anthropic's claude-for-msft-365-install plugin, in the `anthropics/financial-services` GitHub repository, is admin tooling for configuring the Claude Office add-in to call an organization's own cloud (Vertex AI, Bedrock or an LLM gateway) instead of Anthropic's API. The plugin's debug command sorts reports of a missing add-in into three cases, and three questions tell them apart.

**Was the add-in deployed for the first time less than 24 hours ago?** If so, the debug command treats its absence as normal. Microsoft's SLA for first-time deployment visibility is 24 hours, so a fresh deployment may simply not have reached the user yet.

**Is the add-in absent from the user's ribbon?** Check the assignment. Open M365 Admin Center, go to Integrated apps, select the add-in and open the Users tab. Either the user or the user's group must be assigned there. Nested groups aren't supported, so belonging to a group that sits inside an assigned group does not count as an assignment.

**Does it show under "My Add-ins" but without a ribbon button?** Here the suspect is the manifest, the XML file that describes the add-in to Office. Its `<Hosts>` element may not include the Office app that the user has open. The manifest holds two `<Hosts>` lists, and the debug command says to check both:

- the top-level `<Hosts>` list
- the `<Hosts>` list under `<VersionOverrides>`

The first case calls for waiting, the second is checked in Admin Center, and the third is checked in the manifest file.